An identity administrator named Mei Ling has connected her company's Okta sign-in to the server that gives engineers access to Claude. Inspecting the identity tokens that Okta returns, she finds no email address and no group list in them, yet her access rules depend on both.

This happens when the issuer is the Okta org server, whose id_tokens (the identity tokens issued at sign-in) can omit email and groups. The Claude apps gateway handles it with one key in the `oidc` section of `gateway.yaml`, the section that describes the identity provider. With `userinfo_fallback: true`, which is required for that issuer, the gateway fills the missing values in from `/userinfo`.

```yaml
oidc:
  issuer: https://example.okta.com
  client_id: 0oa1example2
  client_secret: ${OIDC_CLIENT_SECRET}
  allowed_email_domains:
    - example.com
  userinfo_fallback: true
```

Mei Ling restarts the gateway afterward, since it reads the file only at startup.